`thinking` is a two-way switch in a Messages API request. It governs the reasoning Claude does before answering. To turn that reasoning off, the request sends:

```json
{"thinking": {"type": "disabled"}}
```

Only models that accept the `"disabled"` value honor this, and just a few models allow it. In the other direction, where thinking is off by default, setting `thinking` turns it on. The default and the accepted values are defined separately for each Claude model.